**The `claude_project_id` path parameter**

`claude_project_id` is the string path parameter in `POST /v1/organizations/apps/projects/{claude_project_id}/tags`, the Update Project Tags method of Claude's Admin API. It holds the ID of the project whose tags are being changed. Treat it as an opaque string. The project tags endpoints, in beta for eligible Claude Enterprise organizations, don't list projects, so the ID has to be found another way before making the call.